A performance engineer suspects that a proxy's memory grows during long agent runs. The program that hosts the proxy isn't able to read another process's memory use, so his usual monitoring shows nothing.

`srt-proxy`, the standalone HTTP proxy of Anthropic's Sandbox Runtime (srt), can report the figure itself, as a diagnostic meant for such hosts. Setting the environment variable `SRT_PROXY_REPORT_RSS_MS` to a positive integer N makes the proxy write a line `srt-proxy rss <bytes>` to stderr every N milliseconds. The number is its resident set size. For a reading every five seconds:

```sh
SRT_PROXY_REPORT_RSS_MS=5000 srt-proxy --lifeline-fd 3 --listen-fd 4 \
  --decider-fd 5 --ca-fd 6 --debug
```

The `--debug` flag is a separate option that logs to stderr. His host collects stderr and picks out the lines that begin with `srt-proxy rss`.